**Managing role-based access control groups from TypeScript**

Two paths cover role-based access control (RBAC) groups. On `/v1/organizations/rbac_groups`, POST makes a group and GET lists groups. On `/v1/organizations/rbac_groups/{rbac_group_id}`, GET reads one group, POST changes it and DELETE removes it. Making, reading and changing yield `BetaRBACGroup`, listing yields `BetaRBACGroupsPageCursor`, and removal yields `BetaDeletedRBACGroup`. The Anthropic TypeScript SDK collects these five beta operations in `client.beta.organization.rbacGroups`.

```ts
client.beta.organization.rbacGroups.create({ ...params })              // -> BetaRBACGroup
client.beta.organization.rbacGroups.list({ ...params })                // -> BetaRBACGroupsPageCursor
client.beta.organization.rbacGroups.retrieve(rbacGroupID)              // -> BetaRBACGroup
client.beta.organization.rbacGroups.update(rbacGroupID, { ...params }) // -> BetaRBACGroup
client.beta.organization.rbacGroups.delete(rbacGroupID)                // -> BetaDeletedRBACGroup
```